`ZOOM_CLIENT_ID` and `ZOOM_CLIENT_SECRET` are the two `.env` keys that the Zoom plugin's contact-center skill marks as required for Zoom Contact Center API/OAuth integrations. The first holds the OAuth app identity for Contact Center APIs, and the second is used for OAuth token exchange. Both values are found in the same place: Zoom Marketplace -> OAuth app -> App Credentials. The Zoom plugin is part of Anthropic's knowledge-work-plugins repository on GitHub.